The eval-audit-and-sweep skill, from Anthropic's "Picking the Right Model" workshop, has an audit check titled "Environment is complete and functional". It asks Claude to confirm that the environment an agent is placed in holds what the task requires: dependencies installed, documentation present, services reachable and fixtures populated. According to the checklist, a task that every model fails because a package is missing, or because a fixture file was never committed, measures the environment and not the model. Claude is also told to distinguish these gaps from deliberate obstacles that are part of the task.